**Q: My company gave me a Claude Enterprise seat, and Claude Code just told me "limit reached." Am I done for the day?**

Check the message itself, because it tells you when your usage window resets. An Enterprise seat draws on a pool of usage included in your organization's plan, and that pool resets on a rolling window.

While you wait, you have two options in Claude Code. You can run `/model` and switch to a lighter model. You can also temporarily fall back to an API key, but only if your organization allows it. Keep in mind that an API key is pay-as-you-go, billed per token to the Console or cloud account it belongs to.